**I suspect a bad batch of purchased material, but there's no ERP data available to the plugin. Surely root-cause-capa can still pin it on the supplier from the other evidence?**

Usually it cannot. In the Claude for Manufacturing plugin, the root-cause-capa skill gets its lot and material-receipt evidence from the ERP, which is NetSuite or Infor M3. When the ERP is unavailable, that evidence is missing, so a supplier-caused determination, the finding that a vendor caused the defect, usually cannot be reached. The skill tells Claude to say exactly that. It is not to reach the determination on weaker grounds.